Hannah, a privacy counsel with ten minutes before her next meeting, has a recap of her setup answers on screen and wonders which part deserves a careful read. In the ai-governance-legal plugin from Anthropic's claude-for-legal repository, the cold-start-interview skill has Claude point her to it directly when showing the closing summary: "Here's what I heard. The use case registry is the part to check hardest — did I capture your red lines correctly? Those drive the triage skill."

The use case registry is the table of AI use cases with their approval status and conditions. Red lines are the automatic nos, regardless of framing. Because the triage skill, which sorts proposed use cases as approved, conditional or not approved, is driven by those red lines, Hannah spends her ten minutes confirming each one.